**I've integrated plenty of OpenID Connect providers. Can I treat Sign in with Claude as standard OIDC, or are there deviations? Is PAR mandatory?**

It's standard, with two known exceptions. For signing in with Claude, a Beta Service whose behavior can change, the sign-in flow and the ID token follow OpenID Connect Core 1.0, and the discovery document follows OpenID Connect Discovery 1.0.

The first exception is the signing algorithm: ID tokens default to ES256, while OpenID Connect's default is RS256. You can switch your app to RS256 in the Claude Console. The second is that your app can't require a new sign-in.

Pushed authorization requests (PAR, RFC 9126) are optional.